Ingrid maintains an in-house alerting tool and wants its messages pushed into engineers' Claude Code sessions. No plugin exists for it, so she builds her own channel, an MCP server that pushes events into a running session. Passed to `--channels`, it never registers: Claude Code starts normally, and a startup notice explains why.

During the research preview, `--channels` accepts only plugins on Anthropic's allowlist, or on her organization's list if an admin has set `allowedChannelPlugins`. A channel under development is tested with another flag, in the `plugin:<name>@<marketplace>` or `server:<name>` form:

```
claude --dangerously-load-development-channels server:<name>
```

The flag works although `claude --help` omits it. On Team and Enterprise plans, and Console organizations deploying managed settings, it is blocked unless `channelsEnabled` is `true`. Channels are unavailable on Amazon Bedrock, Google Cloud's Agent Platform, and Microsoft Foundry.